**Finding missing paperwork in a prior authorization request**

A coverage policy can demand documents that a provider's submission does not contain. To catch this, the Prior Authorization Review skill in anthropics/healthcare goes through each document the policy requires and looks for it in the extracted clinical data. Anything absent is logged as a three-field record:

```python
gaps.append({
    "what": required_doc,
    "critical": determine_if_critical(required_doc),
    "request": specific_request_text(required_doc)
})
```

The record identifies the missing item, flags its criticality and supplies the wording for requesting it. This comparison is Step 6 of the Intake & Assessment subskill (Subskill 1), named the Documentation Gap Check.